**Q: Where do I tell a Claude for commerce agent which platform to call? And can I paste the same model ID string everywhere?**

Check the deployment guide in the Claude for commerce repository (github.com/anthropics/commerce-agents) before you paste anything. Claude for commerce, the open-source blueprint for shopping and merchant agents, has three runtime paths: the Messages API, the Claude Agent SDK, and Claude Managed Agents. For each one, the deployment guide points to the place where the platform is selected and gives the model ID format that is expected.

Keep the platform limits in mind as you read. The Messages API and Agent SDK paths can use the Claude API, Amazon Bedrock, Claude Models on Google Cloud (Google managed), Microsoft Foundry, or your own gateway, while Claude Managed Agents runs on the Claude API.